A market-research tool uses Claude Managed Agents with subagents, and its interface has one panel per subagent. The developer turned on live text for the main session feed and expected every panel to fill in as the subagents wrote. The subagent panels show no live text.

Event deltas (beta) preview response text during generation, and a subagent's previews appear on that subagent's own thread stream. Each panel should read that stream.

Two endpoints accept the `event_deltas[]` parameter. The first is the session-level stream and the second is the session thread stream:

```text
GET /v1/sessions/{session_id}/events/stream?event_deltas[]=agent.message
GET /v1/sessions/{session_id}/threads/{thread_id}/stream?event_deltas[]=agent.message
```

Previews are opt-in per connection, so the developer opens one thread stream for each subagent panel, using that subagent's `thread_id`, and includes the parameter on every one of them.